The type `previous_message_not_found` concerns the stored fingerprint, not the prompt. A fingerprint is the record of hashes and token-count estimates that Claude API cache diagnostics keeps for comparison, and this type means none exists for the supplied `previous_message_id`. Typically the previous request lacked the `diagnostics` object, came from a different workspace, or was sent too long ago. The result gives no evidence about whether the request changed. Include `diagnostics` on every turn and keep consecutive turns close together in time.